**Ranking Claude API consumption by tokens, requests, or time**

An administrator may want Claude token usage ranked by total tokens, by output tokens alone, by uncached input tokens, or by request count, or laid out chronologically. The matching sort values are `total_tokens` (used by default), `output_tokens`, `uncached_input_tokens`, `requests`, and `time`. They go in the `order_by` parameter of the endpoint that returns token counts by type, `GET /v1/organizations/analytics/usage`, part of the beta Usage and Cost Analytics API.